A build engineer runs Claude Code without an interactive screen in a nightly job and sets how hard the model should work in the project's settings. With certain models, the value he configured lost out to the level that the model had launched with.

Claude Code 2.1.280 addressed this for three models: Opus 4.7, Opus 4.8 and Fable 5. Before that release they held their launch-default effort over other choices. From 2.1.280 they stopped holding it over any of the following: `/effort` used in `-p` (headless) mode or in the Agent SDK; an `effortLevel` given in project settings, in managed settings or through `--settings`; and a per-model level. For the engineer, updating to 2.1.280 meant that the launch default of these three models no longer overrode his project `effortLevel`.